The macOS Lifecycle Workflow in the Zoom plugin, a partner-built Claude plugin for Zoom integrations, fixes the moment at which a Zoom Video SDK app starts its media. Step 4 of the operational sequence says "Start media after join confirmation." Media here covers the camera, the microphone and share, matching the flowchart stage "Start camera/mic/share," which comes right after "Join session."